Most questions sent to a 3D-printing support chat on Claude Sonnet 5.5 are easy and run at `low` effort. The app stores each customer message first, and only then does a keyword check spot a tricky warping problem. The developer wants that very answer to get more effort, not the one after it.

Per-message effort (beta, header `mid-conversation-output-config-2026-07-01`) allows it through placement. When the effort-only `system` message comes directly after a `user` turn with new input, Claude's reply to that turn uses the new level:

```python
{"role": "user", "content": "Why do my large prints warp at the corners?"},
{"role": "system", "content": [], "output_config": {"effort": "high"}},
```

A turn holding only `tool_result` blocks doesn't count as new input. On Claude Sonnet 5.5, the change returns a 400 error if the request uses `thinking: {"type": "between_tools"}`.